Skiers ask a resort's chat assistant about lift queues and trail conditions, and its developer wants it quicker without babysitting the investigation. He worries about two things: that work will stall until he answers every question, and that staying quiet will run up charges.

`/claude-api latency-optimize`, the subcommand for cutting time per completed task on the Claude API, handles those two worries differently. For an ordinary open decision, it states a default and starts, so reading the code, fetching pages and profiling where the time goes never wait on him. Money is the one exception: the default for any spend is always "nothing billed". Timing a change uses real API money, so those runs need a yes of their own. A budget he names counts as that yes for every run inside it and for nothing beyond it.